**Should my filter be `reach == "remote"` or `reach != "contained"`?**

*Auditing plugins through the Claude Enterprise Plugins API, and a teammate says the two are nearly equivalent.*

They differ considerably. `reach` summarizes how far a version extends on members' machines and beyond. Matching `remote` is the basic test, and it catches plugins that declare an MCP server or a CLI, for example. Flagging everything other than `contained` is the stricter test. It adds `privileged` versions (those declaring a hook, for instance), `null`, which means unclassified, and any value introduced later.

Neither filter is airtight, since both read the stored value. The server normally computes it when a version is stored, under the rules of that time, so an older version's `reach` can understate what it does.